`k12-lesson-plan-creation` is one of four agent skills in Anthropic's GitHub repository anthropics/k12-teacher-skills, and it gives Claude two instructions about languages in lesson documents. The first is to say "home language" rather than naming a specific language. The second concerns translations: they are printed only into a language that the teacher has named.